**Previewing a file while Claude writes it**

*My `save_report` tool takes a huge text argument. I'd love to show it live, and maybe even start saving early. Safe?*

Showing it live works; saving early needs care. Eager input streaming, also called fine-grained tool streaming, applies to user-defined tools on the Claude API and lets your application display a long tool input while Claude is still writing it. Two cautions come with it. First, the input can arrive as invalid JSON, so your code has to handle that case before it runs the tool. Second, limit anything shown early to actions that can be undone. A preview that you can clear qualifies, while overwriting the user's only copy of a report does not.